To unblock a release of an events-ticketing helpdesk bot, an engineer is about to drop a few entries from Terraform's state. They are a service account and a federation rule, and each run halts on them with an error.

With the Anthropic Terraform provider (`anthropics/anthropic`, in beta) on the Claude API, `terraform state rm` is the wrong remedy. A login or federation profile without the `org:admin` scope can't see those resources, so they may well still exist. The engineer should give the provider block that manages them a credential with `org:admin`. An organization admin can get one this way:

```bash
ant auth login --profile admin --scope org:admin --base-url https://api.anthropic.com
```

Planning again with that credential settles the question: any resource that is really gone appears in the plan as a proposed creation.